Kwame has an Express server behind a coffee roaster's Claude connector. He wants browsing open and order lookups behind a login, and he needs to know where the blocking code goes.

Lazy authentication puts a gate in the `POST /mcp` handler. The TypeScript example, built on `@modelcontextprotocol/sdk` over Streamable HTTP, validates the bearer token, refuses unauthenticated protected calls, and only then creates the transport:

```ts
const token = extractBearer(req);
const authed = await isTokenValid(token);

if (!authed && callsProtectedTool(req.body)) {
  res
    .status(401)
    .set("WWW-Authenticate", WWW_AUTHENTICATE)
    .json({
      error: "invalid_token",
      error_description: "Authentication required for this tool",
    });
  return;
}

const transport = new StreamableHTTPServerTransport({
  sessionIdGenerator: undefined,
  enableJsonResponse: true,
});
const mcp = buildMcpServer(authed ? "demo-user" : null);
await mcp.connect(transport);
await transport.handleRequest(req, res, req.body);
```

`callsProtectedTool` detects a `tools/call` for an account tool, `WWW_AUTHENTICATE` holds the challenge header value, and `isTokenValid` is a stub needing real verification. The `return` must come before the SDK, or the refusal turns into a `200` tool result.